Visitors to a museum ask questions through a guide app that resends the same exhibit catalog to the Claude API every time. The developer wants to compare models for speed but hasn't decided whether to reuse that repeated input.

In a measured latency search, caching is settled before model, effort and thinking are swept. The test is small: take one representative request shape, such as catalog plus visitor question, and time it cold against cached, repeating the comparison. If caching is kept, it joins the baseline, the setup that candidates are compared with.

That timing shows seconds only, so caching still has to meet the eval, the project's scored tasks. Where this search is what turned caching on, the first pass carries one baseline without caching alongside the rest.